**Q: I figured I'd add a second, more open environment to our Claude Tag channel and it would layer on top of the existing one. They merge, right?**

They don't. Each Claude Tag session runs on exactly one environment, the sandboxed compute configuration that carries the network access setting. When you point a Slack workspace or channel at a new, more permissive organization-shared environment, nothing from the old one comes along by itself. Before switching, go through the current environment and copy whatever the work still relies on into the new one. The setup script and the environment variables are typical examples. After that, assign the new environment on the workspace's or channel's page under **Advanced > Sessions > Environment**.